**Q: I've built vector search before, but BM25 is a black box to me. What happens between the query going in and the ranked chunks coming out?**

BM25 (Best Match 25), a lexical search algorithm popular in RAG (retrieval-augmented generation) pipelines, handles a query in four steps, as taught in the Claude Academy course "Claude with Amazon Bedrock":

1. **Tokenize the query.** The user's question is broken into individual terms.
2. **Count term frequency.** BM25 checks how often each term appears across all documents.
3. **Weight terms by rarity.** The less frequently a term is used, the higher its importance score.
4. **Score documents.** BM25 finds the text chunks containing more instances of the higher-weighted terms.